The financial-statements skill, part of Anthropic's finance plugin, has Claude break a total variance into component drivers, a step it calls variance decomposition. It lists seven: the volume/quantity effect, the rate/price effect, the mix effect, new/discontinued items, one-time/non-recurring items, the timing effect and the currency effect. The last of these is defined as the impact of foreign exchange (FX) rate changes on translated results.